What do AI assistants answer about a business, and how is that business found on Google? A Claude marketplace plugin claims both topics in its listing, alongside its analysis of where a website and its ads lose customers. The developer states that the plugin draws on the playbooks its own analysts reason from. That plugin is Anry, made by Flowganise Pty Ltd.